# Decision guide: server-side refusal fallbacks on Claude Fable 5.2

Refusal fallbacks are a beta feature of the Claude Messages API for requests that safety classifiers decline on `claude-fable-5-2`. Four questions settle whether and how to use them.

**What should happen after a decline?** Without the `fallbacks` parameter, the request ends there. With it, the API repeats the request on a fallback model inside the original call, so the client sends no second request. Nothing happens automatically until you opt in, and opting in by default is the recommended practice.

**Where does the request run?**

| Destination | Status of `fallbacks` |
| --- | --- |
| Batches API | Rejects the parameter |
| Amazon Bedrock | Unavailable |
| Vertex AI | Unavailable |
| Microsoft Foundry | Unavailable |
| Claude Platform on AWS | Not listed in the docs |

Batch jobs on Claude Fable 5.2 therefore have to leave the parameter out.

**Which form of the parameter will you send?** The form decides the value of the `anthropic-beta` header.

| Form | Accepted header values |
| --- | --- |
| Array, such as `"fallbacks": [{"model": "claude-opus-4-8"}]` | `server-side-fallback-2026-06-01` or `server-side-fallback-2026-07-01` |
| Scalar, `"fallbacks": "default"` | `server-side-fallback-2026-07-01` only |

The `2026-07-01` value works with both forms. A `server-side-fallback-*` value other than these two returns a 400.

**What does a rescue cost?** When the decline comes mid-stream, after output has begun, it is billed at normal rates. The fallback model's work is charged at that model's own rates, so a turn rescued by `claude-opus-4-8` is priced at `claude-opus-4-8` rates for the rescue portion. A cost estimate for a mid-stream decline followed by a rescue needs both parts.